Jonas, a freelance bookkeeper, has one routine for tidying up client meeting notes. He wants Claude to have it on hand in any conversation, whether or not he is doing finance work, and he assumes that he must copy it into each role package he uses.

A standalone skill is the better fit. In Claude, a plugin bundles the skills and connectors for a role into a single package, but skills and connectors also exist outside plugins. A standalone skill that Jonas adds is available in every session, with or without a plugin.

So he adds the meeting-notes routine once as its own skill. He can keep the Finance plugin for role-specific workflows such as `/reconciliation`, and the notes skill is there in those sessions as well as in sessions that use no plugin.